Tomás, a freelance web developer, has just received the key that lets his automation call Anthropic's API. He is tempted to paste it straight into the YAML file he is about to commit, since that seems the fastest way to get things running.

The FAQ of the Claude Code GitHub Action (anthropics/claude-code-action) advises against that. Among its best practices it says: "Use GitHub Secrets for API keys - never hardcode them". Tomás therefore stores the key as a GitHub Secret and has the workflow refer to it by name, so the committed file holds a reference and not the key's value.

The FAQ's own examples pass the key through the `anthropic_api_key` input this way:

```yaml
- uses: anthropics/claude-code-action@v1
  with:
    anthropic_api_key: ${{ secrets.ANTHROPIC_API_KEY }}
```

Here `ANTHROPIC_API_KEY` is the name of the secret that holds his key.